**Is `context-management-2025-06-27` a feature name plus an API version glued together?**

*A teammate's Python code passes that string in `betas` and I can't parse it.*

It's one identifier, the name of a Claude API beta feature (here, context editing). Beta names typically take the form `feature-name-YYYY-MM-DD`: a hyphenated feature label followed by a date. The API version travels separately, in the `anthropic-version` header.

The whole string goes into the `anthropic-beta` header on raw HTTP requests, or into the `betas` parameter in the Python SDK, which sets that header for you:

```python
client = Anthropic()

response = client.beta.messages.create(
    model="claude-opus-5-6",
    max_tokens=1024,
    messages=[{"role": "user", "content": "Hello, Claude"}],
    betas=["context-management-2025-06-27"],
)
```

`managed-agents-2026-04-01` and `mcp-tunnels-2026-06-22` have the same shape. The pattern is typical, not guaranteed, so copy each name exactly as documented.